**Q: Claude Desktop says `SSH key type ssh-dss (DSA)`. I figure I should delete that old DSA key and start fresh. Correct?**

No, leave the DSA key where it is. That includes your SSH agent, the program that holds loaded keys, because the agent may have your only copy.

For `SSH key type ssh-dss (DSA)` or any error about DSA keys, first list the keys in the agent:

```bash
ssh-add -l
```

If the list includes your DSA key, add an ECDSA key alongside it. If it doesn't, follow the steps that Claude Desktop shows under **Details** in the warning or **View details** in the error. Quit and reopen Desktop once you've made the change.